**Q: A friend mentioned an Anthropic repo called launch-your-agent. What does it actually do?**

launch-your-agent is a Claude Code skill in Anthropic's GitHub repository anthropics/launch-your-agent. It helps a technical founder build an agent on Claude Managed Agents (CMA). That agent can be an internal worker, a piece of the founder's product or a customer-facing agent, and it can be recurring or one-off.

The skill moves through a set flow: interview, build kit, launch, eval and iterate. When the agent should run on a clock, the flow ends with a scheduled deployment. You start it by typing `/launch-your-agent` in Claude Code inside the cloned folder. The README calls the repository a reference implementation that is not maintained and does not accept contributions.